Skills are files containing instructions, scripts and resources that Claude loads dynamically when they are relevant to a task. They package expertise into reusable workflows. At Anthropic, Associate General Counsel Mark Pike and his legal colleagues write Skills to streamline the review of specific types of documents, ranging from NDAs to third-party vendor agreements, as the company reported in December 2025.